**My plan was to shift eligible customers into the ZDR workspace and mark their profiles afterward. Fine?**

Swap those two steps. Once access with zero data retention (ZDR) is on for your Claude Platform organization, first mark each eligible end customer on their user profile, and only then move their traffic to the workspace with ZDR.

Customer communication comes last. Hold off on telling an end customer that ZDR applies until all four of these are true:

1. Access is on.
2. You've recorded that they're eligible.
3. You've marked them.
4. Their traffic has moved.

A match against Anthropic's eligibility list doesn't turn ZDR on by itself.